**Last week's Claude in Chrome side panel chat now comes back with no message content. What happened, and how do I avoid this?**

I run our Claude Enterprise Compliance API export by hand whenever I remember to.

**Answer:** One possible cause is that the user deleted it. After a user deletes a chat or a remote session (a Cowork session in the cloud, started from the side panel), the Compliance API no longer returns its message content. Retention is a second risk, since it can remove conversations from the API before you export them. Both problems grow with the gap between runs, so replace the manual step with an export on a regular schedule that covers local sessions, remote sessions and chats.